**`Only a teammate can approve a shutdown request` in a lead session**

When this refusal shows up in the lead session of a Claude Code agent team, check first whether the teammate has shut down since. The refusal goes back to Claude with the instruction to send a `shutdown_request` instead, and the turn continues, so the shutdown may already have happened. An interactive lead session displays `<name> has shut down.` once the teammate approves. If the teammate is still running, type a request at the lead's prompt:

```text
Ask the researcher teammate to shut down
```